**Q: Could I launch the Managed Agents reference custom tool loop at app boot and let it wait around until someone types their next message?**

It isn't designed to wait like that. The reference loop, the restart-safe TypeScript pattern for answering custom tool calls in a Claude Managed Agents session, begins by reading the session's history. If the last turn recorded there is already over, the loop ends at once. Started at boot on a session whose previous turn has finished, it would return before your user typed anything.

Tie the loop to the message instead:

1. Send the `user.message` event with `client.beta.sessions.events.send`.
2. Start the reference loop after that.

In this order the loop starts on the turn that your message began. The loop needs `@anthropic-ai/sdk` 1.19.0 or later.